A media company uses Claude on Google Cloud in the Anthropic managed setup. Ingrid, a backend developer there, is porting a cleanup script from a sister team that runs on AWS. The script removes unused vaults and passes the workspace in a header, and she cannot tell where that value belongs on her platform.

In the Google Cloud (Anthropic managed) form of the beta Delete a Vault endpoint, the workspace ID sits in the URL path, along with the project and the `global` location. The `DELETE` request also sends the version and beta headers:

```bash
curl https://claude.googleapis.com/v1/projects/$ANTHROPIC_GOOGLE_CLOUD_PROJECT/locations/global/workspaces/$ANTHROPIC_GOOGLE_CLOUD_WORKSPACE_ID/invoke/v1/vaults/$VAULT_ID \
    -X DELETE \
    -H 'anthropic-version: 2026-10-21' \
    -H 'anthropic-beta: managed-agents-2026-04-01' \
    -H "Authorization: Bearer $(gcloud auth application-default print-access-token)"
```

Ingrid drops the `anthropic-workspace-id` header from the ported script, moves the workspace ID into the segment after `/workspaces/`, and keeps `/v1/vaults/$VAULT_ID` at the end, following `/invoke`.